Volunteers at an animal shelter complain that every alert in their mail dashboard looks identical, so an emergency foster request is as easy to miss as a newsletter notice. Lena, who maintains the dashboard, wants importance visible at a glance.

The email-agent demo in the Claude Agent SDK demos repository (anthropics/claude-agent-sdk-demos) specifies a TypeScript frontend component for this, `ListenerNotification`, in `client/components/ListenerNotification.tsx`. It displays a notification raised by a listener, a script that reacts to email events. The component shows the listener name, the message and the timestamp as local time, and picks its colors by priority:

```typescript
const priorityColors = {
  low: "bg-gray-100 border-gray-300",
  normal: "bg-blue-100 border-blue-300",
  high: "bg-red-100 border-red-300"
};
```

Low is gray, normal is blue and high is red. The time comes from `new Date(notification.timestamp).toLocaleTimeString()`. A listener that calls `notify` with `{ priority: "high" }` would make the foster request appear in red.